`client.beta.files.list`, given a session ID as `scope_id`, lists the files associated with one Claude Managed Agents session. This includes whatever the agent wrote to `/mnt/session/outputs/` while it ran. The Python call also passes the beta identifier `managed-agents-2026-04-01` in `betas`, and the resulting entries are found in the `data` attribute of the response.

```python
files = client.beta.files.list(
    scope_id=session.id,
    betas=["managed-agents-2026-04-01"],
)
for f in files.data:
    print(f.id, f.filename)
```